Four months before a marathon, a restaurant manager named Tomasz has a finish time in mind and two doubts. He is unsure the time is reachable, and he suspects that late shifts are hurting his recovery while he runs too many days at a hard pace.

The athletedata plugin for Claude covers each doubt, according to its marketplace listing. Claude can look at sleep, HRV (heart rate variability), resting heart rate and readiness against the user's own baseline, so Tomasz is measured against his own usual values. It can show how training time splits across easy and hard. It can also assess whether a marathon, half or Ironman goal is realistic in the time the person has. Tomasz connects his apps through athletedata, states his goal time and race date, and asks Claude all three questions.